**v2.0 Entra tokens require changing a wizard default**

If a decoded Microsoft Entra token shows `"ver": "2.0"`, the default in the Claude Console's **Connect workload** wizard does not fit it. The wizard, used to federate Azure workloads with the Claude API, starts on v1 for the benefit of tenants with existing registrations that still issue v1.0 tokens. Anthropic requires the registered `issuer_url` to equal the token's `iss` claim exactly, and a v2.0 token carries `https://login.microsoftonline.com/<TENANT_ID>/v2.0`. The option to pick is **v2.0 (login.microsoftonline.com)**, found in the Microsoft Entra tile's **Token issuer** selector.